**Sort order of List Bundle Targets**

The List Bundle Targets endpoint for Claude Tag, a beta part of the Claude API at `GET /v1/organizations/claude_tag/bundles/{bundle_id}/targets`, orders its results by the `created_at` field, newest first. A Bundle Target stands for a Slack channel or Slack workspace that the organization owns and that the Bundle is attached to. The one with the latest `created_at` value leads the `data` array, and older ones follow it.